**Where a `capp_` identifier goes when listing credentials**

An identifier that begins with `capp_` names a Claude Tag Bundle. When you list that Bundle's credentials with the Claude API's beta List Bundle Credentials endpoint, the identifier goes into the URL path as a string, not into the query string:

```
GET /v1/organizations/claude_tag/bundles/capp_011CZkZjLP1cWxj5EtMmdgbq/credentials
```

The path parameter that carries this value is called `bundle_id`, and it decides which Bundle the listing covers.